Diego's Python script for a weather newsletter grabs `message.content[0]` and treats it as a function request. It crashes whenever Claude writes a sentence of explanation before asking for a tool, since the first item is then text.

A Claude API response's `content` is a list that can mix text blocks and tool use blocks, so position is unreliable. Each block has a `type`, and tool requests have the type `"tool_use"`. Filtering on that picks out exactly the requests, however many there are:

```python
def run_tools(message):
    tool_requests = [
        block for block in message.content if block.type == "tool_use"
    ]
    tool_result_blocks = []

    for tool_request in tool_requests:
        # Process each tool request...
```

Inside the loop, Diego runs each requested tool and adds a tool result block for it to `tool_result_blocks`, the list that goes back to Claude.